A database administrator carries the pager on weekends. On hearing that Claude will join the incident channel, he asks whether his 3 a.m. alert will now wait on a model's judgment, and what the team's written thresholds are for if it won't.

The paging policy in `ONCALL.md`, from Anthropic's On-Call Kit, says that deterministic alerts always page humans directly and that "Claude is never in the detection path." His alerts reach him directly.

The written paging criteria serve two purposes. First, they are the values Claude uses when proposing deterministic rules, such as starter rules for new services and tuning proposals after incidents. Second, they define page-severity for Claude's own findings during triage, such as a correlation discovery or an unalerted symptom. Every page or no-page decision is logged per rule 3a of the kit's `CLAUDE.md`.